**The usual AWS-side reason an STS token is rejected**

Among AWS-side causes of a failed Claude API Workload Identity Federation exchange on the STS path, the most frequent involves two URLs that disagree. One is the STS issuer URL of the AWS account, shown as **Get Token Issuer URL** under **IAM > Account settings**. The other is the `issuer_url` registered for the federation issuer. Only an exact match works, and this failure is called an `iss` mismatch.